Outbound fidelity is the request-side duty of anyone who relays other developers' calls to Claude models with preserved thinking, whether through a wrapper library, a proxy or a gateway. Dropping the beta header while forwarding its setting earns a 400 error from the Claude API, and relocating an operator instruction invalidates thinking already in the conversation. In practice that means forwarding the `anthropic-beta` header and `thinking.block_binding` unmodified, and keeping every `role: "system"` message where the caller placed it.